For reviewing Subtext session recordings and managing privacy rules, the Claude marketplace offers a plugin that shares the name Subtext. Those two tasks, recording review and privacy rule management, are the uses that its marketplace entry gives. The entry is marked "Anthropic verified" and sits among the plugin listings on claude.com, at the address claude.com/marketplace/plugins/subtext.